**Why would a latency search end with two winners?**

Two results separate the free gains from the paid ones. A measured latency search on a Claude API workload first finds the eligible configurations: those clearing the quality bar, holding any limit on a second wait, and staying within the cost limit per task. It then picks the fastest on the chosen wait twice, once among those costing no more per task than the baseline (your current setup) and once among all eligible ones. The first shows what the changes give with no money added. The gap between the two is what the extra dollars buy. They're shown side by side with a recommendation, and the user decides.